**Q: As a supervising attorney, I've been told that every citation in a legal-clinic intake summary shows where it came from. Is that accurate?**

Yes, for the Legal issues identified and Jurisdictional notes sections. The `/legal-clinic:client-intake` skill in Anthropic's claude-for-legal repository requires each statute, ordinance, regulation, rule or case citation there to carry a provenance tag:

- `[user provided]` if the supervisor uploaded the text
- `[statute / regulator site]` if it was fetched that session from an official source
- a research-connector tag such as `[CourtListener]` if it came from a tool result in the conversation
- `[model knowledge — verify]` otherwise, which is the default

One example is "RLTO §5-12-080 `[model knowledge — verify]`". The tags tell an attorney who cannot verify a cite against a connector what to check first.